When the detected language is Python, the user is offered Type Hints (mypy for type checking), Black (code formatting) and Pylint (linting and style). When it is TypeScript, the choices become Strict Mode (maximum type safety), Decorators (experimental decorator support) and Path Mapping (module path aliases). Both sets are shown with AskUserQuestion, the prompting tool for Claude Code slash commands, in the "Context-Aware Setup" example command from `interactive-commands.md`, part of the plugin-dev plugin's command-development skill in anthropics/claude-plugins-official.